**Letting Claude reply in guest channels with limited or full access**

Suppose a team wants Claude to answer in a Slack channel shared with guests, but with access narrowed to that channel for as long as a guest is there. The option that does this is Channel only. A team that wants the guest channel treated like every other channel, with all the access configured for Claude, picks Allow. Both choices belong to "Allow Claude to respond to guests," a setting in Claude Tag, the Slack integration offered in beta on Team and Enterprise plans.